# Design note: one conversation service on two clouds

**Goal.** A coding assistant sometimes needs a new operator instruction midway through a session. It will use mid-conversation system messages, which are `role: "system"` entries appended to `messages` in the Claude Messages API, so that the cached prefix survives. The service will run on Claude Models on Google Cloud (Google managed) and on Microsoft Foundry (hosted on Azure), ideally with the same model on both.

**Model choice.** Google Cloud (Google managed) supports the feature in the Messages API on thirteen models: Claude Fable 5.2, 5.1 and 5; Claude Mythos 5.2, 5.1 and 5; Claude Opus 5.6, 5.5, 5 and 4.8; Claude Sonnet 5.6 and 5.5; and Claude Haiku 5.5. Azure-hosted Foundry is the tighter constraint. Its Messages API list holds Claude Opus 5.5, Claude Opus 5, Claude Opus 4.8, Claude Sonnet 5.6, Claude Sonnet 5.5 and Claude Haiku 5.5. All six are also on the Google list, so any of them works as the shared model. Claude Opus 5.6 and the Fable and Mythos models are ruled out for the shared role: within Microsoft Foundry, they are listed for this feature only when Anthropic does the hosting. The design selects Claude Opus 5.5.

**Server-side state.** The feature leaves none to manage. As a request-shape capability of the Messages API, it sends these messages down the standard inference path, and nothing remains stored on the server once the response is done.

**Data-handling status, for reference.** Mid-conversation system messages are HIPAA eligible. They are also eligible for zero data retention, subject to restrictions that apply to Covered Models. The endpoint named for both statuses is `/v1/messages`, when it is used with `role: "system"` messages.